**What does "extended thinking" actually do in Claude? I keep seeing it mentioned and can't tell if it's just a longer answer.**

It isn't a longer answer. Extended thinking is a Claude feature that gives the model time to reason through a complex problem before it generates its final response. You can think of it as Claude's internal monologue, laid out step by step.

The reasoning shows how Claude breaks your problem down, what it considers along the way, and how it arrives at its answer. That visibility is useful in two situations: when you want to understand why Claude reached a particular result, and when you are debugging a complex task and need to see how the problem was approached.